**Was INC-2004 in the anthropics/oncall-kit repo a real outage? I found a thread about integration tests being skipped after a regex change and wondered if it actually happened to Anthropic's CI.**

No, it's invented. The file `test-fixtures/corpus/threads/INC-2004.md` in the anthropics/oncall-kit GitHub repository is headed "INC-2004 — 2026-05-18 (FICTIONAL — test fixture)". It is one of the made-up incident threads that the kit keeps under `test-fixtures/corpus/threads/` as test fixtures, meaning sample data for testing. Jordan Lee, who reports the missing tests, and Priya Shah, who traces them to a skip-filter over-match and calls for a revert, are fictional people. The 2026-05-18 date and the events are sample data too, so the thread shouldn't be cited as a real incident.